**Self-test: four scenarios with Claude Haiku 5.5**

Try each scenario about Claude Haiku 5.5 (`claude-haiku-5-5`) before reading its answer.

**1.** A catalog job must produce about 200k tokens in a single response. Which API, and with what addition?

*Answer:* Use the Message Batches API and send the `output-300k-2026-03-24` beta header, which lifts the output limit of Claude Haiku 5.5 to 300k tokens there. The synchronous Messages API stops at 128K. Batch requests also get a 50% discount on input and output.

**2.** A company builds everything on Google Cloud. What are its options?

*Answer:* It has two: Claude Models on Google Cloud (Google managed) and Claude Models on Google Cloud (Anthropic managed). The model ID is `claude-haiku-5-5` in both.

**3.** A search feature already uses Claude Haiku 5.5, which has the fastest comparative latency in the current lineup, yet it feels slow. What else can be changed?

*Answer:* Model choice is one of several ways to cut latency. The developer can also select an effort level (the `effort` parameter steers thinking depth), shape the prompt, and stream the output. Prompt length, output length, and thinking effort all bear on the actual time.

**4.** A writer wants to read the instructions that Claude Haiku 5.5 is given on claude.ai. Are they public?

*Answer:* Yes. The Claude Platform release notes include the system prompt that Claude Haiku 5.5 uses on claude.ai and in the Claude apps.